**Starting a new project on Claude Fable 5.2. Is there anything I should add to every request from day one?**

Add the server-side `fallbacks` parameter. It belongs in `claude-fable-5-2` code by default. If Claude Fable 5.2 declines a request on policy grounds, the Claude API takes that same request and runs it again on the fallback model you named, all within the one call you made. Your code sends one request and gets one response back. Leave the parameter out and a declined request simply ends.

The feature is in beta. The Batches API rejects the parameter. It is unavailable on Amazon Bedrock, Vertex AI and Microsoft Foundry and is not listed for Claude Platform on AWS, so on those platforms register the Python SDK's client-side `BetaRefusalFallbackMiddleware` instead.